Controlling applications and changing system settings are the two examples given for what a person might ask Claude to do on a Mac with one marketplace plugin. Both are offered as things to try, and both rely on AppleScript commands run through `osascript` on macOS. The listing that proposes these requests belongs to the Control your Mac plugin.